**Installed Claude for Outlook. No Claude button anywhere. What now?**

Open or select a message first, then look again. Check the spot where your particular Outlook client places the Claude button, because the location depends on the client you use.

Desktop Outlook adds a second possible cause: the add-in may not appear there right away after installation. If you have a message selected and the button is still missing, restart Outlook and check once more.

It is also worth confirming that your client is supported. Claude for Outlook runs in Outlook on the web and in Outlook on Windows or Mac with a Microsoft 365 subscription. It does not run in Outlook on iOS or Android, or in Outlook 2016 and 2019 perpetual or volume-licensed editions.